**Second tool call returned two hits, yet the citation says index 4**

*My retrieval tool ran twice in one Messages API conversation: three `search_result` blocks the first time, two the second. Isn't 4 out of range?*

Index 4 is valid, and it points at the last hit from your second call. The `search_result_index` field in a search result citation is one counter for the whole request. It begins at 0 and numbers each `search_result` block in the order it appears, continuing across messages and tool results without resetting.

In your conversation, the first tool result holds indexes 0, 1 and 2, and the second holds 3 and 4. Blocks placed directly in a user message join the same sequence according to their position. To resolve a citation, collect all search results from the request into one flat, ordered list and look the index up there.